An hour after a test run delivered its final output, the user sends `claude-opus-5-6` an unrelated follow-up question in the same conversation. No call is running anymore, yet `messages` still hold the `status: "running"` result that first answered the test call and the late result that brought its outcome. On the Claude Messages API, either block is enough to trigger a requirement of async tools: this request, and every later one with that history, needs an entry for the wait tool, whose type is `wait_20261101` and whose name is `wait`.